Getting rid of the chat that is already on screen doesn't require a trip back to the chat list in Anthropic's iOS app. A user on a consumer plan like Claude Pro or Claude Free can remove it in three steps from inside Claude for iOS: tap the three-dot "⋯" control at the top right corner, choose "Delete," and confirm the deletion.